Two customers of a pet-sitting marketplace have the addresses `sam.lee@example.com` and `samlee+dogs@example.com`. The developer is adding sign-in with Claude (beta) and wonders whether the authentication library can merge new logins into existing accounts automatically.

It may do so only if it obeys every rule of the account-linking step, where the app creates or links an account after validating the ID token. Those rules include a strict comparison against the token's `email` claim:

1. Lowercase only the letters A to Z in both addresses, without a built-in case function, which might alter other letters too.
2. Require the complete addresses to be identical, leaving dots and anything after a `+` in place.

Under these rules the two addresses above differ, so the existing account stays unchanged. Looser matching could put a user into someone else's account, so a library that can't meet every rule shouldn't link by email address.